**Sweep's finished and we've chosen an effort level for Claude. Okay to delete the test requests and the scoring script?**

Keep both, and record in your report where they live. The curve you measured for `output_config.effort` belongs to one workload on one model, and it doesn't transfer to another of either. You will need the sample requests and the outcome check again whenever one of these happens:

- You migrate to a different Claude model.
- You make a major change to the prompt.
- The workload shifts, for example when an agent that answered research questions starts handling long coding tasks.

Each of the three calls for a new sweep on the Claude API.